A legal-memo drafting tool keeps its Claude client in one module, with a proxy, a retrying transport and custom time limits. That module uses `httpx` for nothing except the `anthropic` Python SDK. Its developer expects to edit every `httpx.` reference for the 1.x upgrade.

One line is enough. Version 1.x needs these objects to come from `httpx2`, a fork with the same classes and behaviour, so replacing `import httpx` with an aliased import redirects all of them:

```python
import httpx2 as httpx
from anthropic import Anthropic, DefaultHttpxClient

client = Anthropic(
    timeout=httpx.Timeout(60.0, connect=5.0),
    http_client=DefaultHttpxClient(proxy="http://proxy.example", transport=httpx.HTTPTransport(retries=1)),
)
```

Everything below the first line is identical to the 0.x code. The alias suits modules where the SDK is the only consumer of `httpx`.